**Support mailbox: thinking on Opus, Sonnet, and Haiku models**

*"We're still on Claude Opus 4.6. Must we upgrade to use thinking?"*

No. Thinking, where Claude reasons through a problem before answering, is supported on `claude-opus-4-6`. The other Opus 4 models with support are `claude-opus-4-5-20251101`, `claude-opus-4-7`, and `claude-opus-4-8`. The Opus 5 models with support are `claude-opus-5`, `claude-opus-5-5`, and `claude-opus-5-6`.

*"Can Haiku think, or do we need Sonnet for that?"*

Both families have supported models. For Haiku, the IDs are `claude-haiku-4-5-20251001` and `claude-haiku-5-5`. For Sonnet, they are `claude-sonnet-4-6`, `claude-sonnet-5`, `claude-sonnet-5-5`, and `claude-sonnet-5-6`.

*"Our help desk bot starts on `claude-haiku-5-5` and escalates hard tickets to `claude-opus-5-6`. Should we clean out the thinking blocks at the handoff?"*

Leave them in and don't edit them. Thinking blocks, the parts of a response that hold the thinking, can be sent to another model or platform unchanged. If the receiving model is unable to read one, the Claude API drops that block and leaves it off the bill. Some switches keep the reasoning and some don't, so avoid assuming that it always carries over.

*"After the escalation the bot only chats, with no tools. Can we stop returning blocks then?"*

You can, though continuing is recommended. Models that keep earlier thinking blocks put that reasoning to use on later turns. If the bot enters a tool loop again, storing the blocks and sending them back becomes a requirement.